**Worked example: a denied call in a plain `-p` run**

Suppose a developer works on a machine where Claude Code's `sec-default` mod is seated. A deny rule covers a certain Bash command, and the developer has installed a plugin that answers allow on `tool.check`, the event where hooks give permission verdicts. Hoping to make the allow count, the developer passes `allowModsToOverrideDenyRules` as `true` through `--settings` and starts a plain `-p` run.

The option has no effect. The mod consults only the managed source, through `$.settings.read({ source: "policy" })`. It ignores the key in `--settings` exactly as it would in a personal, project or local settings file. Had the policy been unreadable, the rules would have held as well.

The call is therefore denied, with its own message. The mod's notice about the held verdict, which other sessions show in both the transcript and the debug log, appears in a plain `-p` run in the debug log alone. It follows this form:

```
The deny rule in your settings (<rule>) stands over <plugin>'s answer on this <tool> call (allowModsToOverrideDenyRules)
```

A second held verdict with the same name and kind in that session adds no new line, because the person is told once per name and kind. If the plugin had kept the deny but changed its words or the rule it named, the line would have been identical.

Consider one variation, in which sec-default's `tool.check` hook itself fails during the call. Its `.catch` then answers from the single run it can read. The plugin rewrote that verdict, so the call is refused in sec-default's own words, the rules and hooks never having been consulted. A run that rejected is refused the same way, whereas a verdict left alone or only tightened would stand.